A broad question such as "What are best practices for REST API design?" mentions no article, link or document, so Claude replies directly and retrieves nothing. This is expected behavior when the web fetch tool is enabled on Claude Platform. Claude reserves `web_fetch` for requests aimed at a specific page or document, and leaves it unused for open-ended or general-knowledge prompts that lack such a reference.